**Standard data retention** is the 30-day retention setting for a Claude Platform workspace, and a workspace that has it can have a customer-managed encryption key (CMEK) attached. The only other eligible kind of workspace is one that uses Enterprise Frontier Safeguards, which is in beta. Anthropic lists this attachment restriction as the change that CMEK brings for zero data retention (ZDR).